**Q: My understanding is that if I want my MCP server listed in the directory, Anthropic would rather I host it remotely than ship a bundle. Correct?**

A: Correct. The build-mcpb skill in the mcp-server-dev plugin states that Anthropic recommends remote MCP servers for directory listing, and it links to https://claude.com/docs/connectors/building/what-to-build for more. MCPB, the bundle format that packages a local MCP server with its runtime, is described there as the secondary distribution path. The same skill still treats MCPB as the sanctioned way to distribute a local server, so it remains the route when your server has to run on the user's machine.